Being signed in, or holding a token, doesn't guarantee that the Claude SDK or CLI authenticates with it. Both tools send an API key from the environment instead when they find one. On the Claude API, this is the thing to check after a failed attempt to add, change, or delete an OpenTelemetry destination (the endpoint configuration for span export). The fix is to leave `ANTHROPIC_API_KEY` unset.